**Q: After I rotate an MCP tunnel token on the Admin API, which response field holds the new secret? I see two long strings.**

Read `tunnel_token`. The deprecated Rotate Tunnel Token endpoint, `POST /v1/organizations/tunnels/{tunnel_id}/rotate_token`, returns a `BetaOrganizationTunnelToken` object. An example 200 response:

```json
{
  "id": "ttkn_bb97000eaec162831399ca9b6684a4fdf5be49ace5683057b017aab5c87e19e0",
  "tunnel_token": "eyJhIjoiRVhBTVBMRSIsInQiOiJFWEFNUExFIiwicyI6IkVYQU1QTEUifQ==",
  "type": "tunnel_token"
}
```

The other long string is `id`, which begins with `ttkn_` in this example, and `type` is `"tunnel_token"`. The value in `tunnel_token` is the one a connector must use if it restarts after the rotation. Since this endpoint will be removed after a migration window, new integrations should go to `/v1/tunnels` on the Claude API.